An accountant at a small firm has taken on a client that holds digital tokens, and she needs a way to get those holdings categorized and recorded in the client's books while working in Claude. Breezing is listed in the Claude marketplace for this kind of work. It is crypto accounting software made for accountants, finance teams and Web3 businesses, and its listing sums up the job as "Categorize, reconcile and book crypto in your ledger."

The marketplace entry is a connector, a link that gives Claude the same Public API a team uses behind the Breezing dashboard. The ledgers that Breezing books journals to are Xero, QuickBooks Online and Bexio. To use it, she signs in to Breezing, creates an API key, and adds the Breezing connector in Claude.